NexCode, T-Mobile's in-house AI development platform where engineers use Claude, was linked to several results in Anthropic's December 17, 2026 article. After rolling it out, T-Mobile doubled the speed at which it delivers new features in T-Life, the app customers use to manage their wireless service and access benefits. The company also doubled its app software release cadence, and 70% of critical issues were caught at the first level of review, before customers saw them.